CMEK (customer-managed encryption keys) on Claude Enterprise switches off OpenTelemetry export from Cowork sessions in the cloud. In the unified Claude experience, which brings chat and Cowork together, the shutoff covers cloud runs of scheduled tasks. It also covers whichever part of a chat runs in the cloud.